A short-term bearer token is one of two types of Amazon Bedrock API key, a credential for calling Claude in Amazon Bedrock without request signing. It is valid for up to 12 hours, or until the AWS session that generated it ends if that happens sooner. Its permissions are those of the IAM identity that generated it, and it functions only in the AWS region where it was created.